**Q: Isn't the Team and Enterprise help for Claude just one long list of articles? I need billing info and don't want to scroll through everything.**

It isn't a single list. The "Team and Enterprise plans" collection in the Claude Help Center (support.claude.com) is split into seven sub-collections, each grouping articles by topic:

1. Plan overviews
2. Get started
3. Billing
4. Admin management
5. Analytics and usage
6. Capabilities
7. Security and compliance

For your question, open Billing and skip the other six. The same approach works for other Team or Enterprise plan questions: choose the sub-collection whose name fits the topic, such as Admin management for administering Claude or Analytics and usage for usage questions.